Waiting until the first of the month to learn whether a new agent works is not appealing to the developer of a beekeeping supply store's inventory tool. She would like output this afternoon, with the timer still switched off.

Her agent is set up as a scheduled deployment in Claude Managed Agents (beta), which starts sessions on a cron schedule. The `run` endpoint fires it on demand, and it is allowed even while the deployment is paused. In Python:

```python
client.beta.deployments.pause(deployment.id)
run = client.beta.deployments.run(deployment.id)
```

The second call creates a session right away. It also writes a deployment run, the record of one attempt to start a session, with `trigger_context.type: "manual"`, which tells her tests apart from scheduled runs. Once the output looks right, she unpauses and commits to the schedule.